More than an hour without approval, counted after you accept the terms for offering customers zero data retention (ZDR) on Amazon Bedrock, is the point at which to contact your Anthropic account team. A few minutes' delay can happen. What you're waiting for is Anthropic's approval of the AWS account itself, which says nothing about whether a given end customer is eligible. Even with the approval in hand, hold the opt-in until every bit of ineligible traffic has been moved out of the account.